Lawyers at a small firm use an app that passes their questions to the Claude API. Each contract is a private 80-page PDF on the firm's server, and a lawyer may ask twenty questions about the same one. The developer, Ingrid, notices that every request is huge.

Her code sends the contract as base64, the file written out as text, and base64 puts the whole file in every request. Twenty questions mean the full 80 pages are included twenty times. Sending by URL isn't available, since the contract has no public address.

A large or reused file with no public URL is better uploaded once with the Files API, which stores it and returns a short file ID. Ingrid then sends that ID in the `source` of the document block, the block type for PDFs, with each new question.